**Q: Which SDK features does the Chief of Staff Agent recipe actually exercise?**

The Chief of Staff Agent, recipe 01 of the Claude Agent SDK recipes in Anthropic's claude-cookbooks repository, explores seven features:

- CLAUDE.md files hold persistent instructions for memory and context.
- Output styles tailor communication to different audiences.
- Plan mode does strategic planning without execution for complex tasks.
- Custom slash commands give user-friendly shortcuts for common operations.
- Hooks automate compliance tracking and audit trails.
- Subagent orchestration coordinates specialized agents for domain expertise.
- The Bash tool runs Python scripts for procedural knowledge and complex computations.

The agent built with them serves as an AI Chief of Staff for a startup CEO.